An online furniture shop plans to rewrite its whole catalogue of product descriptions with the Claude API, reusing one long style guide in every request. Amir, the developer, has a cost spreadsheet with only two numbers per model, input and output. It cannot show what bulk submission or a reused prompt would save.

The Claude Platform Pricing page, https://platform.claude.com/docs/en/about-claude/pricing, has the full price list, including batch discounts and prompt caching rates. For Claude Sonnet 5.5, the base price is $2 per million input tokens and $10 per million output tokens. Batch API requests get a 50% discount on both. With prompt caching, a 5-minute cache write costs $2.50 per million tokens, a 1-hour write costs $4, and a cache read costs $0.10.

Cache read prices differ by model, so Amir looks up each candidate model's rate on the Pricing page instead of copying one figure across rows.